`case "thinking" if block.thinking:` is a guarded Python match arm that prints a thinking block only when it has text. It belongs in a loop over `response.content`, the blocks of a Messages API response that may include interleaved thinking (Claude's reasoning between tool calls):

```python
for block in response.content:
    match block.type:
        case "thinking" if block.thinking:
            print(f"Thinking: {block.thinking}")
        case "tool_use":
            print(f"Tool call: {block.name}")
        case "text":
            print(block.text)
```

The remaining arms read `block.name` for tool calls and `block.text` for text.